At a community college, Dwayne is building an assistant that fills in a course registration form with a name box, a comments area, a semester dropdown and a tick box for the newsletter. He wonders whether each kind of field needs separate handling. In Anthropic's beta Messages API, the browser tool `form_input` sets the value of a form element and covers four kinds: input, textarea, select and checkbox. What changes between them is the value supplied. A checkbox takes a boolean, so the newsletter box is set with true or false. A select, which is the dropdown, takes either an option's value or its text. The name box is an input and the comments area is a textarea, so the same tool handles Dwayne's whole form.